**Q: Reviewing a diff in a Claude Code cloud session. Can I give line-level feedback, and can I diff against my release branch rather than the one the session started from?**

Yes to both. In the diff view, leave inline comments on the specific lines you want Claude to look at, then send those comments to Claude with your next message.

For the comparison, the diff view shows the session's changes against its base branch by default. Select **Compare against** and pick your release branch, or any other branch in the repository. To reach the diff view, click the line counts on the **Changes** card, which appear after Claude pushes its changes to a branch.